**Can I join usage data to workspaces by ID across Claude Platform, or will the default workspace break the join?**

That depends on which report supplies the data. The default workspace has a regular `wrkspc_` ID, and these three places use it:

- the `anthropic-workspace-id` header on API responses
- the `scope` field of a Developer API key scoped to the default workspace
- the Usage and Cost Analytics API, which reports the default workspace's usage and cost under that ID

The legacy Usage and Cost API is the outlier. Its reports show `null` as the `workspace_id` for the default workspace. If your pipeline reads legacy reports, map those `null` values to the default workspace's ID before joining, or the rows won't match.